A technology lead at a mid-sized investment firm has to approve every tool before the deal team installs it. One analyst has requested a shortcut for studying how a target company earns and keeps money from its customers, and the lead wants to read exactly what it asks Claude to do.

The shortcut is the `unit-economics` slash command in the private-equity plugin of Anthropic's `anthropics/financial-services` repository. Its main instruction is one sentence:

```
Load the `unit-economics` skill and analyze customer economics, ARR cohorts, net retention, and revenue quality.
```

Claude is told to do two things. It first loads a skill that shares the command's name, `unit-economics`. It then analyzes four areas: customer economics, ARR cohorts, net retention and revenue quality. The lead can review the command quickly and should also read the skill it loads. According to the repository's README, the firm remains responsible for verifying outputs.